**Pass the resumption token back exactly as received**

A resumption token comes at the end of a Claude response and has to be sent back without alteration. When the value on the request is malformed, or is not one that Anthropic issued, the Claude API responds with a 400 `invalid_request_error` and does not start the turn over. Sending the unchanged token is the remedy. The Resumable Messages beta labels this failure `resumption_token_invalid`.